**Large `max_tokens` values in batches after moving to Claude Opus 5.6**

Setting `max_tokens` (`maxTokens` in Java and PHP, `MaxTokens` in C# and Go) above the standard limit makes a Claude Opus 5.6 request fail with an error, batches included. Pipelines most exposed are those that generated extra-long batch output on Claude Opus 5.5 and need to bring the value back within the standard limit. They got the higher ceiling from a beta header that has no effect on Claude Opus 5.6:

```text
output-300k-2026-03-24
```